Before approving a release, a QA tester wants automated proof that the team's Zoom service can get an access token and keeps it for reuse. The Zoom plugin for Claude offers two such tests in its guide "Backend Automation with Server-to-Server OAuth". Both call `getZoomToken()`, the guide's function for fetching and caching the token. The first checks that the token has three segments separated by dots. The second confirms that Redis holds a value under the key `zoom_s2s_token` after the call.

```javascript
describe('S2S OAuth', () => {
  it('should get valid access token', async () => {
    const token = await getZoomToken();
    expect(token).toMatch(/^[A-Za-z0-9_-]+\.[A-Za-z0-9_-]+\.[A-Za-z0-9_-]+$/);
  });

  it('should cache token in Redis', async () => {
    await getZoomToken();
    const cached = await client.get('zoom_s2s_token');
    expect(cached).toBeTruthy();
  });
});
```

Here `client` is the Redis client.